**Q: How does the Zoom plugin's reference design decide between reusing an access token and fetching a new one?**

It looks at the time remaining. `TokenBroker.getToken()` in the Zoom plugin's distributed meeting fallback reference (anthropics/knowledge-work-plugins) reads the cache entry `zoom:s2s-token` and returns its access token when more than 60 seconds are left:

```ts
const cached = await this.cache.get('zoom:s2s-token');
const now = Date.now();
if (cached && cached.expiresAtMs - now > 60_000) {
  return cached.accessToken;
}

const gotLock = await this.lock.acquire('zoom:s2s-token:refresh', 10_000);
```

With no cached token, or one with 60 seconds or less remaining, the broker tries to take the distributed lock `zoom:s2s-token:refresh`, which has a 10,000 ms time to live. Only after getting that lock does it fetch a fresh token, and it releases the lock in a `finally` block.